Marta finished a freelance website job and archived the client's folder, but she wants Claude Code, Anthropic's terminal coding tool, to stop holding anything about that project. She does not want to hunt for leftover files by hand.

Claude Code 2.1.126 added a command for this:

```bash
claude project purge [path]
```

It deletes all Claude Code state for a project, which covers four things: the transcripts, the tasks, the file history and the project's config entry. The square brackets mark where the project path goes. The command supports the options `--dry-run`, `-y/--yes`, `-i/--interactive` and `--all`. Marta can run it with the path of the finished project and choose among those options according to how she wants the deletion handled.